Four Claude models can generate output faster through the Messages API on one Google Cloud platform: Claude Fable 5.2, Claude Mythos 5.2, Claude Opus 5.6 and Claude Opus 5.5. The last two can also do so inside Managed Agents there, while Claude Fable 5.2 and Claude Mythos 5.2 are not listed for that API. Every one of these combinations has the status "available" rather than research preview. The platform is Claude Models on Google Cloud (Anthropic managed), and the feature, switched on with `speed: "fast"`, is fast mode.